**Q: Where did the "Sandbox blocked" line above the Claude Code input go? I relied on it to see when the sandbox stopped a command from reaching a site.**

Claude Code 2.1.354 (December 21, 2026) removed that line, and the information moved to two other places. Sites that the sandbox blocked show under the command that was blocked, so look at the command itself instead of above the input. For a command that ran in the background, the notice that the command ended gives the number of blocked sites. A missing "Sandbox blocked" line in 2.1.354 or later therefore doesn't tell you that nothing was blocked.